The `/claude-api build-eval` command is what a Claude API cost-optimization report names when its next step is an eval prerequisite. The cost workflow (`/claude-api cost-optimize`) includes a minimal eval recipe of its own, and `build-eval` produces a fuller eval than that recipe does. Tradeoff levers, meaning budgets, effort, model choice and multi-model architectures, stay proposals for as long as they still need an eval.